**Decision guide: sessions fail on a `claude remote-control` server**

The Claude Code shell command `claude remote-control` starts a server that serves Remote Control sessions, which run on your machine and are reached from claude.ai/code or the Claude mobile app. Read the terminal where the server runs and pick the matching branch.

**Does it say `Session failed: working folder not found:` with a quoted path?**
No folder exists at that path, so the session couldn't start.
- Server still running: restore the folder and start the session again, or stop the server.
- Server exited: run `claude remote-control` again from a folder that exists.

**Does it warn "The program file this Remote Control started from is gone"?**
The file the server launched from is missing, and new sessions run the newer version that replaced it.
- Claude Code installed on network storage: restart the server now and follow the install instructions for network storage.
- Any other install: new sessions start without a restart. To bring the server onto the newer version as well, stop it and run `claude remote-control` again.

**Does it say `Session failed: program not found:`?**
The program file is gone and Claude Code found no newer version to run. Stop the server, install Claude Code again if `claude` doesn't run in your shell, then run `claude remote-control`.

**Does it say `Session failed: spawn error:` with `ENOENT`?**
This is another form of the missing-program failure, with the same fix. Check your version too. Before v2.1.318, a missing working folder produced this error and named a program file instead of the folder. Those versions also failed new sessions after the program file disappeared, even when a newer version was installed.